List settings on a self-hosted Claude Managed Agents server take two notations, and the place where you set the value picks the notation. In the YAML settings file, the value is a YAML list. In an environment variable, it is one comma-separated string. With placeholder entries, the file form is `[first, second]` or one `-` line per entry, and the variable form is `first,second`.